Creating an Agent Skill and fetching one return differently named types under the Claude Skills API's `skills-2025-10-02` beta header: `CreateSkillResponse` for the first and `GetSkillResponse` for the second, following a pattern of one type per operation. Code that references those names needs updating when the header is removed. The current API uses just four types in their place: `Skill`, `SkillVersion`, `DeletedSkill` and `DeletedSkillVersion`.